An engineer has an interview next week at a company that builds contract software for lawyers, and she wants to know how big it is and whether it is still growing. The company is Spellbook, whose Claude-powered agents draft and review contracts inside Microsoft Word. According to Anthropic's case study, Spellbook has grown to 5,000 customers and 250 employees, and its growth accelerated after the Claude-powered features launched.

The same case study fills in the picture. Spellbook launched in 2022, and its 5,000 customers span 80 countries. They range from law firms to in-house legal teams, meaning lawyers employed by a business, at companies like LG, Dropbox, and eBay. Usage runs to about 530,000 contract reviews a month and more than 700,000 chat messages from practicing lawyers each month. These counts describe Spellbook as of the case study's publication.